**Q: My app lets users pick a Claude model from a dropdown. I've been hardcoding context limits and feature flags per model in a config file. Is there a way to stop maintaining that by hand?**

Yes, query the Claude Models API. For every available model it returns three things you can use here: `max_input_tokens`, `max_tokens` and a `capabilities` object. With those values, your code can discover programmatically what a model supports, so the hand-kept table is no longer needed. For your dropdown, the app could read the entry for the selected model, take the token limits from `max_input_tokens` and `max_tokens`, and inspect `capabilities` to decide which feature toggles to show.